Before approving a weekend database upgrade, a change manager wants to see how the company's systems are linked in PagerDuty. She is looking at it from two ends: a customer-facing offering that the business tracks, and the technical component being upgraded.

PagerDuty exposes service dependencies through two paths, and the right one depends on the kind of service. The endpoint reference of the `pagerduty-api` skill in Anthropic's `claude-tag-plugins` repository lists them:

```
GET /service_dependencies/business_services/{id}
GET /service_dependencies/technical_services/{id}
```

The first returns the dependencies of a business service. The second returns the dependencies of a technical service. If the offering is set up as a business service and the database as a technical service, she calls the first path with the offering's ID and the second with the database's ID.